Grant money for a bird-count nonprofit's sighting classifier covers one build and twelve months of light upkeep. The volunteer developer wants a model that is current and will stay callable through the funded period, which starts in mid-October 2026.

Claude Haiku 5.5 (`claude-haiku-5-5`) is built for high-volume tasks such as classification, and three lifecycle facts answer the timing question. Its status is Active (latest). Anthropic released it on October 7, 2026. Its retirement will come no sooner than October 7, 2027.

That last date is the earliest possible retirement, not a scheduled shutdown day. A twelve-month plan beginning in mid-October 2026 runs slightly past it, so the commitment covers almost all of the grant but not the final days. The developer can note October 7, 2027 in the handover file and check Anthropic's model deprecations page as it approaches.